# Troubleshooting: a Cowork session is refused after restricting Claude Code providers

**Symptom.** An administrator restricts managed machines to Amazon Bedrock. Afterward, a user whose Desktop app is signed in to claude.ai starts a Cowork session that runs directly on their own machine, and the session is refused.

**Background.** The `allowedProviders` key, set in Claude Code's endpoint-managed settings, limits the API providers that a managed machine may use. It requires Claude Code v2.1.285 or later. A Bedrock-only `managed-settings.json` looks like this:

```json
{
  "allowedProviders": ["bedrock"]
}
```

**Cause.** When Desktop is signed in to claude.ai, a Cowork session running directly on the user's machine is counted as the `"anthropic"` provider. An MDM policy or managed settings file whose `allowedProviders` list leaves out `"anthropic"` therefore blocks that session, and the file above leaves it out.

**Options.** The fix depends on what the organization is willing to permit.

1. Leave the list as it is. Only Amazon Bedrock stays allowed, and these local Cowork sessions continue to be refused.
2. Add `"anthropic"` to the list. The Cowork session is then accepted, but the same entry also allows sessions sent to Anthropic directly.

```json
{
  "allowedProviders": ["bedrock", "anthropic"]
}
```

**Related checks while editing the list.** An organization that has also enabled the Mantle endpoint needs `"mantle"` in the array as well. Some endpoints additionally need an endpoint variable set in a managed `env` block. To see which provider a given Claude Code session is actually using, run `/status` in it; the output also names the base URL and proxy.